Graham has decades of shell habits. In Claude Code he keeps pressing `Ctrl+F` to move the cursor one character forward, and he expects `Ctrl+X Ctrl+E` to open his editor.

Claude Code 2.1.83 brought the keys closer to readline, the line-editing conventions he knows. `Ctrl+X Ctrl+E` became an alias for opening the external editor, and `Ctrl+G` still works. "Stop all background agents" moved from `Ctrl+F` to `Ctrl+X Ctrl+K`, so it no longer shadows readline's forward-char. If Graham prefers other keys, `chat:killAgents` and `chat:fastMode` can be rebound in `~/.claude/keybindings.json`.

That release also changed `Ctrl+L`, which now clears the screen and forces a full redraw, the way to recover when Cmd+K leaves the interface partially blank. To clear what he has typed in the prompt, Graham uses `Ctrl+U` or presses Esc twice.